A paralegal supporting a nonprofit's employment attorney is asked to open the report that was drafted yesterday on a supervisor complaint. The conversation window is closed, and she needs to find the file on the attorney's machine.

The internal-investigation skill in the employment-legal plugin of Anthropic's claude-for-legal repository tells Claude to write the memo draft to a fixed path:

```
~/.claude/plugins/config/claude-for-legal/employment-legal/investigation-[slug]/memo.md
```

Here `[slug]` is the placeholder that distinguishes one investigation's folder from another, and the draft itself is `memo.md`. The skill cautions that every file it creates, memo drafts included, inherits the privilege and confidentiality status of the underlying investigation, and that distribution beyond the privilege circle can waive privilege over the entire investigation.